**One open stream across a Fable 5 refusal**

A streamed Claude Fable 5 reply does not need a second event loop when a refusal occurs. Events from Opus 4.8 arrive on the same stream, spliced in by the Anthropic Python SDK's `BetaRefusalFallbackMiddleware`. Your code keeps iterating, then checks the final message's `model` to see who answered. To get this, open two contexts together: the reusable `BetaFallbackState` and `client.beta.messages.stream(...)`.

```python
from anthropic import Anthropic, BetaFallbackState, BetaRefusalFallbackMiddleware

client = Anthropic(middleware=[BetaRefusalFallbackMiddleware([{"model": "claude-opus-4-8"}])])
state = BetaFallbackState()
messages = [{"role": "user", "content": "Hello, Claude"}]

with (
    state,
    client.beta.messages.stream(model="claude-fable-5", max_tokens=1024, messages=messages) as stream,
):
    for event in stream:
        if event.type == "text":
            print(event.text, end="", flush=True)
    print(stream.get_final_message().model)
```